A new sales hire plans to email a prospect, phone them and connect on LinkedIn, and he needs suitable wording for each channel.

One request to the Common Room plugin's compose-outreach skill produces all three, clearly labeled and following `references/outreach-formats-guide.md`:

- The email has a subject line and a body of 3–5 sentences.
- The call script has a conversational opening of 1–2 sentences, a value bridge of 2–3 sentences tied to a signal that explains why he is calling and why now, and a single low-friction ask such as a 15-minute call.
- The LinkedIn message is under 300 characters, warm and personal, with no pitch.

Tone depends on the situation. The skill calls for a warm, conversational voice for inbound or community signals and a more formal one for cold or executive outreach.